A person who wants to learn through Claude whether a local Taskrabbit service is offered nearby, and at what price, can use an MCP connector built for that job. It gives Claude the ability to check service availability and pricing in the user's location. The Claude marketplace lists this connector under the name Taskrabbit Booking Assistance, at claude.com/marketplace/plugins/taskrabbit, for finding and booking Taskrabbit services near the user.